**Extracting one frontmatter value in a slash command**

Reading a single value such as `verbose` from a user's YAML frontmatter takes one pipeline: `grep` finds the line starting with the key, `cut` takes the second colon-separated field, and `tr` deletes spaces.

```bash
grep "^verbose:" .claude/plugin-name.local.md | cut -d: -f2 | tr -d ' '
```

The pipeline runs only after `if [ -f ".claude/plugin-name.local.md" ]` confirms that the config file is present. It is the technique used by the configurable Claude Code command template in the marketplace-considerations reference, part of the command-development skill in the plugin-dev plugin.